**All I want is a ten-line Python script against Claude Platform on AWS. Is there something simpler than request signing, and if I ask for a 24-hour token do I get one?**

Use a short-term API key. Claude Platform on AWS supports these where SigV4 (AWS request signing) isn't practical, with browsers and simple scripts as typical cases. You mint the key with the token-generator package for your language, then pass it as `api_key`:

```python
from anthropic import AnthropicAWS

client = AnthropicAWS(api_key=short_term_key)  # region and workspace ID from the environment
```

You won't get 24 hours. The key lives for whichever is shortest: the duration you requested, the time until the underlying credential expires, or 12 hours. A 24-hour request therefore yields 12 hours at most, and less if the credential behind it expires sooner.